How quickly does a revocation take hold? A ski-resort operator asks this about its lift-status agent, and the developer has assumed that the answer is "instantly."

Under workload authorization grants (beta) in self-hosted Claude Managed Agents, the server trades a signed JWT for an OAuth access token that the agent uses at an MCP server. An issued token can keep working until it expires, even after it is revoked. The self-hosted servers also reuse a session's token until it nears expiry, for an hour at most. During that time, the session can miss changes made at the authorization server.

Revoking alone is therefore not an immediate cutoff. To make new calls under the grant fail, the developer removes the MCP server's entries and toolsets from the agent and from each subagent that any of its versions lists.